Asking about a client's ledger and acting on what comes back can happen in one Claude conversation when the client's QuickBooks Online or Xero books are connected to Claude. That is the purpose stated in a Claude marketplace listing: "so you can ask questions about a client's ledger and act on the answers in the same conversation." The plugin described that way is Numbers Game, listed as NumbersGame MCP.